How much cheaper is a request sent through the Batch API, and what does a prompt cache read cost on a particular Claude model? Batch API requests are 50% off. Cache reads have no single rate: they cost 10% of the base input price on Claude Sonnet 5, 5% on Claude Sonnet 5.6, and 2.5% on Claude Fable 5.2. Both kinds of figure belong to the full price list, which Claude Platform publishes on its Pricing page at https://platform.claude.com/docs/en/about-claude/pricing.